`event.id` is the idempotency key for Anthropic webhooks in a Slack–Managed Agents bridge. When a delivery fails, Anthropic retries it with the same top-level `event.id`; Slack does the equivalent with the same `event_id` inside the request body. The claude-quickstarts setup guide says to dedupe on both. It adds a timing rule: mark an Anthropic id as handled only once handling has finished. If handling threw, the retry has to be processed, or the agent's reply is lost.